Rafael leads a backend team and has Claude Code review pull requests and leave its findings as a comment. He used to notice an extra cloud session starting just to publish that comment, and he wanted a direct way to reach the comment so he could share it with the author.

The command he runs is `/ultrareview` with the `--post` flag:

```
/ultrareview --post
```

Claude Code 2.1.269 (September 11, 2026) changed how it publishes. From that version, `/ultrareview --post` posted the PR comment directly when the findings arrived and printed the link to the comment. The earlier behavior was to start a second cloud session to post it.

Rafael copies the printed link into his team chat. If he still sees a second cloud session doing the posting, `claude --version` tells him whether his installation predates 2.1.269.